**Q: Our firm is in private practice. Why does the ip-legal infringement-triage skill want a matter opened before we've decided to do anything?**

The reason the skill gives is that infringement triages often lead into cease-and-desist drafting or takedown routing. So the infringement-triage skill in Anthropic's claude-for-legal repository says to open a matter when two conditions hold: no matter is currently active, and the practice is private. A matter here is a workspace with its own folder where outputs are written. The aim is to keep the triage, the cease-and-desist letter and any downstream response together in one workspace. If a matter is already active, the instruction to open one doesn't apply.